A podcast platform writes episode summaries through the Claude API. After the team switches models, the prompts are unchanged and the summaries look about as long as before, yet billed output tokens have gone up.

One explanation to check is thinking, the reasoning a model does in addition to its visible answer. A workload that ran without thinking can bill more output tokens after it moves to a Claude model where thinking is always on.

If the new model is one of those, effort is the main control over thinking spend, and it is set through `output_config.effort`. The team can test lower levels on its evaluation set and compare cost per completed summary. Disabling thinking is not a safe shortcut, since some current models reject a disabled or budgeted `thinking` configuration with a 400 error. Lowering `max_tokens` would only truncate responses.